**Q: I'm new to Zoom Virtual Agent. How is Claude supposed to choose between website guidance and mobile guidance when I use the Zoom plugin?**

The choice follows what you ask for. The `build-zoom-virtual-agent` skill, in the partner-built Zoom plugin in the GitHub repository anthropics/knowledge-work-plugins, has three platform sub-skills: `web/SKILL.md`, `android/SKILL.md` and `ios/SKILL.md`. Its routing guardrail gives Claude two rules for picking among them. If you ask only for a website bot embed and campaign controls, Claude is told to stay on the web skill. If you ask for mobile native wrappers around web chat, Claude is told to route to the Android skill or the iOS skill.